**Q: If our inference provider is unreachable for a couple of hours, do my recurring scheduled tasks just give up? I thought they stopped trying after an hour.**

**A:** About one hour was the older limit. In third-party (3P) deployments, Claude Desktop v4.16336.0 (2026-11-03) changed recurring scheduled tasks to retry for up to about three and a half hours when the inference provider can't be reached, so a two-hour outage falls inside that window. Claude notifies you of the first failure and of the final outcome. It also notifies you when tasks are waiting for you to sign in again.